**Q: Our Cyber Verification Program approval should land next week. Can I schedule the security team to start on the restricted model through our cloud provider that same day?**

Give it more room than that. On cloud providers, access to the Cyber Verification Program's restricted model follows approval by about five business days, so approval day isn't the day users can start.

A committed contract adds two more items: a form and a private offer in the cloud marketplace. If you're an admin moving from Claude Enterprise to Claude Desktop on a cloud provider, put the roughly five business days, plus the form and private offer if they apply to you, into the schedule as lead time.